A bicycle manufacturer signs up for a warranty-claims assistant and asks that its retained Claude prompts and responses land in storage it runs itself, not in the vendor's shared bucket. The vendor's developer considers copying files across each night.

Enterprise Frontier Safeguards (EFS, in beta) on Claude Models on Google Cloud (Google managed) covers this directly. With the data controls API, also in beta, the vendor sets the manufacturer's encryption key and bucket on the manufacturer's user profile, the per-customer record named on each request. The developer should ask the vendor's Anthropic account team for the full steps first.

Two things must happen before the setting is accepted. The manufacturer proves that it owns the Google Cloud project holding the key or bucket, and Anthropic approves the manufacturer as an end customer. Until both are done, setting the key or bucket returns a 400 error.